Testing is the state in which every new Linked billing OAuth app on Claude Platform begins. During that stage, linking is restricted to the people entered on the app's **Test users** list. The restriction lasts until the app has been published and is live. Linked billing, in beta on the Claude API, lets customers pay for a product's Claude usage through their own Claude organization.